The tax-opportunity-scan skill, included in the Zocks Advisor Intelligence plugin for Claude, builds a household's full tax opportunity picture from every analyzed meeting on record. It works across two horizons. One of them is current-year items with deadlines, such as deferral capacity or a second plan nobody checked. The skill is meant for financial advisors and will not run without the Zocks MCP connection.